# The end of Claude Code's own auto mode classifier requests

In Claude Code's auto mode, a classifier examines actions such as shell commands and network requests before they run. Where server-side checks are on, the server performs most of these checks within the session's own model requests. When they can't reach a session, Claude Code falls back to sending classifier requests of its own.

A cutoff arrives on February 16, 2027, at 18:00 UTC. From then on, Claude Code v2.1.345 or later with `CLAUDE_CODE_AUTO_MODE_SERVER=0` set stops sending its own classifier requests, whichever provider is in use. In any session other than a cloud session, it also disregards the `0` and asks the server to check every action that needs checking. Manual mode or Accept edits mode avoids those checks for most actions.

A second variable changes on the same date. On the Anthropic API, reached directly or through `ANTHROPIC_BASE_URL`, setting `CLAUDE_CODE_DISABLE_EXPERIMENTAL_BETAS=1` leaves the server's checks on from February 16, 2027.

Gateway users may feel the effects sooner. Behind an LLM gateway, approval prompts or denials can already take the place of Claude Code's own classifier requests, regardless of the value of `CLAUDE_CODE_AUTO_MODE_SERVER`.

Keeping auto mode's checks takes three tasks, all before February 16, 2027:

1. Update every Claude Code install to v2.1.345 or later. An earlier version can show a permission prompt, a denial, or a request error from that date.
2. Stop the gateway prompts or denials: have the gateway pass the server's checks through, remove `CLAUDE_CODE_AUTO_MODE_SERVER=0` if set, remove `CLAUDE_CODE_DISABLE_EXPERIMENTAL_BETAS=1` if the gateway doesn't need it, and restart Claude Code, since `/clear` isn't enough.
3. Test the setup on v2.1.345 or later to see whether the server checks it.